A tech lead named Omar is about to hand a saved Claude Code conversation file to a teammate to show how a refactor went. He assumes it holds only the back-and-forth between him and Claude.

He should open it first, because a Claude Code transcript, the session record kept on disk under `~/.claude`, can contain more than the visible chat. Claude Code may record what it sent to the model along with his messages. Four things fall in that group: the system prompt, the tool definitions, the request parameters, and any instruction files it loaded. CLAUDE.md, the file of project instructions read at session start, is one such file. Since the transcript is plaintext, his teammate could read all of this directly, along with the file contents and command output that passed through tools.